A founder in Manchester is selling her company and has been told to get a lawyer's review before the deal is certified as ready to close. She has no lawyer to call.

The gate in the closing-checklist skill, part of Anthropic's claude-for-legal corporate-legal plugin, appears for non-lawyers before a closing certification and says where to look. Anyone who needs an attorney, solicitor, barrister or other authorised legal professional is directed to contact their professional regulator for a referral service:

- In the US, the state bar.
- In England & Wales, the SRA or the Bar Standards Board.
- In Scotland, Northern Ireland, Ireland, Canada or Australia, the Law Society.
- Elsewhere, the jurisdiction's equivalent.

For the Manchester founder, that means the SRA or the Bar Standards Board. Claude is told not to produce the final "ready to close" certification past this gate without an explicit yes on attorney review.